The per-session `model` override in Managed Agents (beta) replaces an agent's model for one session, and it does not carry over the `effort` saved on the agent. When the override has no `effort`, the session runs at the default effort level of the model that the override names. When it includes `effort`, that value becomes the session's level. The override is supplied through the `agent_with_overrides` form of `agent` on session create.

```python
agent={
    "type": "agent_with_overrides",
    "id": "agent_abc123",
    "model": {"id": "claude-opus-5-6", "effort": "high"},
}
```